A request in the Model Context Protocol (MCP) can be answered in two ways: with a result when it succeeds, or with an error when something went wrong. The 2026-07-28 schema gives each outcome its own interface, `JSONRPCResultResponse` for success and `JSONRPCErrorResponse` for failure. A handler that has to accept both outcomes works with their union, which is named `JSONRPCResponse`.

```typescript
// MCP 2026-07-28: result or error
type JSONRPCResponse = JSONRPCResultResponse | JSONRPCErrorResponse;
```